**Should I create a throwaway repo just to hand the agent some spreadsheets?**

They sit in a folder and have never been under version control. I saw that self-hosted Claude Managed Agents can clone repos and wondered if that's the standard way in.

**Answer:** For files that aren't in a repository, move data in and out of the session instead. Attaching a Git repository suits different jobs: you want the agent to review your code, you want it to answer questions about that code, or you want its changes on a branch your team can review. In those cases the session starts with the repository cloned in its sandbox, and the agent can read the code and push to branches you allow. Loose spreadsheets fit the data-moving route.